Marcus manages a group of junior engineers who are learning to use Claude on Amazon Bedrock. He had planned to write his own checkpoint questions for each topic and wanted something marking the end of the training.

The Claude Academy course "Claude with Amazon Bedrock" already has such checkpoints. It contains 8 quizzes. Seven of them each close a module: working with the API, prompt evaluations, prompt engineering, tool use, Retrieval Augmented Generation, features of Claude and Model Context Protocol. The eighth is the final assessment quiz. The Agents module has no quiz of its own in the outline, which ends with a completion badge.

Marcus can ask each engineer to take a module's quiz after its lessons. The quiz on tool use, for example, is quiz 4 of 8 and is listed at 3 minutes.